Where does the model ID go in a gateway address? On a self-hosted Claude Managed Agents server, you mark the spot with `{model}` if the model gateway uses the `vertex-raw-predict` or `bedrock-invoke` format. A `vertex-raw-predict` gateway adds a fixed rule for the ending: the address has to finish with `/{model}:rawPredict`. The address itself is the value of `inference.gateway.url` (`CMA_INFERENCE__GATEWAY__URL`), which the `gateway` inference provider requires as the URL that receives every model call.